INC-2003.md is a fictional incident thread in Anthropic's oncall-kit GitHub repository, stored as a test fixture at `test-fixtures/corpus/threads/INC-2003.md`. Its heading dates it 2026-05-12 and marks it "FICTIONAL — test fixture". In the thread, an alerts bot reports `ci-flaky-test` firing at 08:31, and a responder named Dan Kovac takes it on. He scopes the failure rate by pipeline, checks recent releases and merges, and reads one full failure log. His root cause is a single test flaking on spot runners because of resource contention. He applies a temporary skip with an expiry, routes it to the owner, and resolves the incident at +25m.